# Questions about tokens and timing in Claude Sonnet 5.6 tool loops

**Why did my response end before the tool call?**
Thinking is always on in Claude Sonnet 5.6 and counts toward `max_tokens`. This Python SDK pattern replaces `tool_choice={"type": "tool", "name": "get_weather"}`:

```python
client.messages.create(
    model="claude-sonnet-5-6",
    max_tokens=1024,
    tools=[{**tool, "strict": True} for tool in tools],
    tool_choice={"type": "auto"},
    messages=[
        {
            "role": "user",
            "content": "What's the weather in Paris? Use the get_weather tool.",
        }
    ],
)
```

A real Messages API request should also specify an effort level and leave space for thinking, or it can stop short of the call.

**How large should `max_tokens` be?**
With strict tool use (tools marked `strict: true`) or structured outputs, allow roughly double the output you expect, thinking included. A Claude Sonnet 5.6 response can use more output tokens than it returns.

**Can dropping thinking blocks change token use?**
Yes. Under the `thinking-binding-controls-2026-08-01` beta header, setting `thinking.block_binding.prefix_mismatch_behavior` to `"drop_block"` makes the API discard thinking blocks whose preceding system prompt, tools or messages were edited. The response's top-level `input_transformations` array lists them. Output tokens can rise as a result, so the setting is a temporary measure.

**Is a quiet stream stalled?**
Not necessarily. When streaming structured outputs or strict tool use on Claude Sonnet 5.6, output comes in bigger pieces, with gaps of up to 30 seconds between events. Raise any short idle timeout.

**What if the stream ends partway through a tool call?**
A call lacking a `content_block_stop` event must be discarded, neither run nor sent back. That stream can close with an `error` event.